**Beta everywhere it is offered, and ZDR eligible**

Whether a deployment runs on Microsoft Foundry, on Claude Models on Google Cloud (Google managed or Anthropic managed), on Claude Platform on AWS, on Amazon Bedrock or its bedrock-runtime variant, or on the Claude API directly, Claude's short notes between tool calls have the same status: beta. They are also eligible for zero data retention (ZDR), subject to the restrictions on Covered Models. The feature is called progress updates, and supported models including Claude Sonnet 5.6 write them as `thinking` blocks.